One path segment is matched by `*`, several by `**`, and a pattern ending in `/**` takes in its named root as well. The pattern as a whole is compared against the full directory path, not in the gitignore style. Its anchors, `//`, `~/`, and `/`, are the ones that Claude Code's Read and Edit rules use. These are the matching rules for `Cd` patterns, which govern where `/cd` can move a session.